Priya leads a small data platform team whose company runs DataHub. Some days her engineers build integrations with new systems. On other days they look things up in the catalog, fill in missing descriptions or chase a data quality problem. She wants to know whether one add-on for Claude covers both kinds of work.

DataHub Skills does. It is a plugin listed in the Claude marketplace at claude.com/marketplace/plugins/datahub-skills. The listing describes it as a DataHub development and interaction toolkit with skills for connector planning, PR review, catalog search, metadata enrichment, lineage tracing, data quality management and connection setup. Connector planning and PR review serve the building side of Priya's team, while search, enrichment, lineage, quality and setup serve the daily catalog work. To get it, she opens the listing page and selects "Add to Claude".